**Style notes for reporting a Claude API latency result**

These notes cover how to word a report after trying a speed-up on an application that calls the Claude API.

**Lead with the completed task.** The headline figure is the wait users felt for a finished task. The four diagnostic measures come afterwards, to show where the wait originated: time to first token (TTFT), time to first visible output, time to finish, and output speed in tokens per second (OTPS).

**Keep speed and duration apart.**
*Weak:* "OTPS rose, so replies are done sooner."
*Better:* "OTPS rose; time to finish is reported separately below."
OTPS describes only the stretch from the first token to the last, with thinking tokens counted. Time to finish, also seen as TTLT, is how long the complete response takes.

**Report an invisible gain as invisible.**
*Weak:* "Caching is on, so startup is faster."
*Better:* "With caching, the TTFT difference was inside the noise; can't tell."
TTFT is a model-dependent floor plus reading time for the uncached part of the prompt, so caching targets a real component. Its gain in seconds can still be too small to see.

**Never describe a change as free.**
*Weak:* "The loop refactor is harmless."
*Better:* "The loop refactor was timed against the current loop in the same run."
A change to an agent loop can move the total in either direction, and every latency lever carries some risk.

**State what happened to quality.** Cite the eval result next to the timing. If the project has no eval, mark the timings "quality not checked" and note that `/claude-api build-eval` builds one.